The arguments of `client.Beta.Agents.Update` in the Anthropic Go SDK come in a fixed order: `ctx`, the ID of the Claude Managed Agents (beta) agent, then an `anthropic.BetaAgentUpdateParams` value. The ID is positional. The struct carries `Version`, set to the existing `agent.Version` and wrapped with `anthropic.Int`, together with the fields being changed, such as `System` wrapped with `anthropic.String`.

```go
updatedAgent, err := client.Beta.Agents.Update(ctx, agent.ID, anthropic.BetaAgentUpdateParams{
    Version: anthropic.Int(agent.Version),
    System:  anthropic.String("You are a careful code reviewer."),
})
```